Developers who want Claude Sonnet 5.5 to crop a dense chart or a technical drawing don't have to design the tool definition from nothing. Cropping is one of the abilities, along with zooming and running code on the image, that improve the model's accuracy on these inputs, though for technical drawings only at `high` effort and above. A working definition is provided in the Claude cookbook's crop tool recipe at https://platform.claude.com/cookbook/multimodal-crop-tool.